How can you tell that a downloaded zero data retention (ZDR) eligibility CSV is intact? Its size and SHA-256 hash must both equal the values Anthropic reports, and one mismatch is enough to require fetching the entire file again. The values arrive in the Claude API's version-listing response (beta `platform-efs-attestation-2026-11-05`), which has a `data` array and `next_page`. Each entry, of `type` `eligibility_list`, has an `id`, `policy`, and `created_at`, and its `file` object holds `size_bytes` and `sha256`. In the Python SDK:

```python
client = anthropic.Anthropic()

page = client.beta.user_profiles.eligibility_lists.list(
    policy="efs_edc_20261119",
    limit=1,
)

for version in page.data:
    print(version.id, version.file.size_bytes, version.file.sha256)
```